**Q: If I teach Claude which tables to use and how our metrics layer is laid out, that should be enough for a good Slack data bot. Am I missing something?**

Anthropic's data team started with the same instinct when deploying its analytics agent on Claude Tag, according to its August 2026 article. The plan was a single "knowledge skill," a markdown file teaching Claude which tables to use and how the semantic layer is organized. The team quickly determined that this would give correct numbers but stop short of useful insights. Most data consumers, it said, ask open-ended and ambiguous questions such as "what's driving this dip?" or "show me this data as a funnel." Answering those requires the agent to know how an analyst would work with the data, in addition to where it lives.